# Go/no-go review before sending user profile IDs on Claude API requests

A user profile ID is the opaque `uprof_` value that marks a Claude API request as made for a particular end customer. Answer these questions before the first production request carries one.

**Is Claude reached through a cloud platform?** If so, stop and check that platform's arrangement, which should be known before the first user profile is created. The platform decides which organization holds your user profiles and how you send their IDs.

**Are the user profiles in the right organization?** They belong in the organization that serves your end customers. Your own usage doesn't need a user profile. Your Anthropic account team, or Anthropic support if you have no account team, can say whether that usage needs a separate organization.

**Does the sending credential qualify?** It qualifies if it comes from that same organization and can call the Messages API.

**Is there exactly one user profile per end customer?** A company has a single user profile, and requests for any of its people carry that ID. A list with one user profile per employee, or one per workspace, is a no-go.

**Does any traffic pass through a workspace with an attached user profile?** An ID normally works through every workspace in the organization, since the user profile belongs to the organization as a whole. A workspace that has a different user profile attached is the exception, and you can't replace or remove the attachment.

**Was the code generated by `/claude-api user-profiles` in Claude Code?** In that case it isn't sending IDs yet. Find the setting named in the subcommand's final report and turn it on.